A finance manager suspects that the date for cancelling a rarely used software subscription went by last week and that nobody sent notice. She wants confirmation and a view of what can still be done.

Mode 4 of the renewal-tracker skill, in the commercial-legal plugin of Anthropic's claude-for-legal repository, is what the skill calls "the bad news report". It lists agreements whose cancel-by deadlines have passed with no cancellation recorded, showing counterparty, the missed date, the renewal date and status.

```
/commercial-legal:renewal-tracker --missed
```

The report gives three options. The team can negotiate a late cancellation, which the skill says "rarely works but worth asking". It can accept the renewal and mark next year's cancel-by date now. It can also check the agreement for any other termination rights, such as termination for convenience or for cause.